A free account is enough on the Whimsical side for anyone who wants to make flowcharts, mind maps, wireframes and docs in Whimsical from Claude. The step that the Claude marketplace listing asks for is connecting a Whimsical account, and it says that free accounts are supported. This condition applies to the Whimsical plugin for Claude.